Farid is writing input validation for a server that hands out bus timetables. When a client asks for one file's contents, he has to decide which missing fields make the request malformed and which absences are normal. His first draft checks only for the address.

For the Model Context Protocol (MCP) 2026-07-28 schema, the parameters of a `resources/read` request, which a client sends to read a specific resource URI, are defined as follows:

```ts
interface ReadResourceRequestParams {
  _meta: RequestMetaObject;
  inputResponses?: InputResponses;
  requestState?: string;
  uri: string;
}
```

Two fields are required: `_meta`, a `RequestMetaObject`, and `uri`, a string. Farid's draft overlooked `_meta`. The other two are optional: `inputResponses`, of type `InputResponses`, and `requestState`, a string. His validator should accept requests with or without that optional pair.